`_meta.ui.visibility` is the field on an MCP (Model Context Protocol) tool that a server's maintainer edits to give Claude a tool that the server lists only for its own interface. While the tool is listed for that interface and not for Claude, a Claude Code cloud session counts it as unavailable, as in `3 of 13 tools available`. Adding `model` to the field gives Claude the tool. Someone who doesn't maintain the server has nothing to fix.